`MAX_CONCURRENT` caps how many subagents run simultaneously in the Claude API's Python orchestration mode example:

```python
MAX_CONCURRENT = 10
```

That number also matters for safety. The example's bash tool has no sandbox, and the fan-out to subagents puts several agents to work in parallel, each executing model-written commands directly on the local machine. The exposure therefore comes from the whole group rather than from one agent. Pick a directory and environment you are comfortable exposing, and add sandboxing before going beyond local experimentation.